**Q: My most important graph nodes appear in lots of documents, yet each has only a thin one-line description. I thought the node would combine all of them?**

It doesn't at first. In the Claude Cookbook knowledge graph guide's Python pipeline, a node starts with only the one-line description from whichever document mentioned it first. Richer content comes from a separate step called entity summarization.

That step targets hub nodes, the entities that show up in many documents. It pools every mention, adds the graph neighborhood (the node's known relations) as context, and has Claude synthesize a full profile. The guide uses `claude-sonnet-5-5` for this work. The resulting summaries become the node content that you surface in search results or feed to downstream question answering.